`timeout` is a request option in the Anthropic PHP SDK, measured in seconds, that changes how long a non-streaming Claude API request may run. Without it, such requests time out after 10 minutes. The example sets 20 seconds as the default for all requests and 60 seconds for one request.

```php
use Anthropic\Messages\Model;
use Anthropic\RequestOptions;

$client = new Client(requestOptions: RequestOptions::with(timeout: 20));

$result = $client->messages->create(
    maxTokens: 1024,
    messages: [['role' => 'user', 'content' => 'Hello, Claude']],
    model: Model::CLAUDE_OPUS_5_6,
    requestOptions: RequestOptions::with(timeout: 60),
);
```